**Setting up logging for a Python backend. Is there a per-call identifier worth saving in case we ever need Anthropic to look into a request?**

Save `_request_id`. Most methods in the Anthropic Python SDK, `client.messages.create()` among them, return an object carrying that property, and the SDK fills it in from the `request-id` response header:

```python
from anthropic import Anthropic

client = Anthropic()

message = client.messages.create(
    max_tokens=1024,
    messages=[{"role": "user", "content": "Hello, Claude"}],
    model="claude-opus-5-6",
)
print(message._request_id)  # for example, req_018EeWyXxfu5pfWkrYcMdjWG
```

Include that value whenever you report a request to Anthropic. Read it on the top-level returned object, because nested objects and messages built from a stream raise `AttributeError` for it. Within a `with client.messages.stream(...) as stream` block, log `stream.request_id`.